As a quick validity test for a film distributor's customer ID, a subtitle-translation service submits a message batch and treats acceptance as a pass. The batch is created, yet not one subtitle file comes back.

The test is too weak. The ID identifies a user profile, Anthropic's record for one end customer, sent in the `anthropic-user-profile-id` header. Unless the workspace has a user profile attached, creating a batch through Message Batches checks only the format of the ID. A well-formed ID that would fail the rest of the check, for example one from a different organization, still yields a created batch. Every request in it then ends with an `errored` result containing an `invalid_request_error`.

Read the per-request results to find this failure. To test an ID directly, send one Messages API request with it, since the Claude API rejects a malformed or unrecognized ID with a `400`.